A newspaper's sports-statistics assistant was mistakenly set up with the elections desk's tunnel ID. While cleaning up, the developer lists the elections desk's running deployments and ignores one that sits shut down between votes.

That list is too short. After correcting a Claude Enterprise MCP tunnel's domain or ID, the certificate authority (CA) fingerprint comparison covers the corrected install and the wrong tunnel's installs, including stopped ones. He prints the fingerprint for each, using that install's own name (in place of `mcp-tunnel` where the name differs).

The result decides whether the CA can be revoked on the elections tunnel. If another install there prints the same fingerprint as the sports install, even the dormant one, the CA stays. Requests fail on any install that still uses a revoked CA. A research preview tunnel follows these steps only on release 3.0.0 or later.